**Meridian AI plugin for Claude: how many tools, and what are they called?**

The Meridian AI plugin, which lets Claude query a firm's Meridian data, lists 13 tools on its Claude marketplace page. A tool here is a named operation that the plugin makes available to Claude. In alphabetical order, they are:

- `get_report_data`
- `list_filter_attributes`
- `search_companies`
- `search_deals`
- `search_document_content`
- `search_documents`
- `search_emails`
- `search_interactions`
- `search_meetings`
- `search_notes`
- `search_people`
- `search_reports`
- `whoami`

Ten of the 13 names begin with `search_`. Documents appear in two separate tools, `search_documents` and `search_document_content`, and reports also appear twice, in `search_reports` and `get_report_data`.